# How to turn off bundled skills in Claude Code

Bundled skills and bundled workflows load unless you disable them. These steps switch them off and deal with `/doctor`, which needs separate handling.

**1. Try it for one session.** Set the environment variable `CLAUDE_CODE_DISABLE_BUNDLED_SKILLS` to `1`. Bundled skills stay off for that session.

**2. Make it lasting.** Add this Boolean to a user, project, local, or managed settings file:

```json
{
  "disableBundledSkills": true
}
```

The variable and the setting only work in the off direction against each other. If one of them disables bundled skills, the other cannot bring them back.

**3. Know what remains.** Built-in commands such as `/init` are hidden from the model but still accept typed use. Anything in `.claude/skills/` or `.claude/commands/`, along with skills from installed plugins, loads as usual.

**4. Handle `/doctor`.** `disableBundledSkills` treats it like the built-in commands, so you can go on typing it. To hide it, set `DISABLE_DOCTOR_COMMAND` instead.

**5. Target one bundled skill rather than all.** The `skillOverrides` setting changes the visibility of a single skill by name. When the override sits in managed settings or in a file passed with `--settings`, you may key it on a bundled skill's alias and it also applies to the skill. For instance, `checkup` is the alias for `/doctor`:

```json
{
  "skillOverrides": {
    "checkup": "name-only"
  }
}
```

With `"name-only"`, Claude sees the skill's name without its description.